By default, a self-hosted Claude Managed Agents server identifies a caller from the token's `sub` claim and finds group membership in its `groups` claim. When your OpenID Connect provider puts those values elsewhere, name the right claims in the issuer's `auth.issuers` entry: `subject_claim` for identity and `groups_claim` for groups. To reach a value nested inside another claim, begin the name with `/`, and the server treats it as a JSON Pointer. For example, `/profile/id` points to `id` inside `profile`.